**Q: Claude Console says retention for our default workspace is managed at the organization level. How do I get 30-day retention on?**

Use a different workspace. When the Claude Console reports that the default workspace's retention is managed at the organization level, 30-day retention belongs on another workspace.

Open the Data retention page at `platform.claude.com/data-controls/retention` and pick the other workspace from the dropdown menu at the top. Select **Standard data retention**, which some organizations see as **Anthropic managed**, and click **Save**. Retention starts only after you accept the terms in the confirmation dialog. Requests from that workspace to Covered Models, the models that require 30-day retention by default, then succeed. The setting applies to that workspace's requests to every model.